Claude Sonnet 5.6 is the current Sonnet model on Claude Platform, and Claude Sonnet 5 is a legacy model. Anthropic suggests that developers still using Claude Sonnet 5 consider migrating to Claude Sonnet 5.6. The two models match on several headline specifications: each has a 1M-token context window, a 128K-token maximum output on the synchronous Messages API, and base pricing of $2 per million input tokens and $10 per million output tokens.